**Q: We run our own collector for observability data. How do I get the Claude apps gateway to pass telemetry along to it, with an auth token?**

Use the optional `telemetry` section of `gateway.yaml`. The Claude apps gateway forwards OTLP telemetry to the destinations listed under `telemetry.forward_to`. Each destination has a `url` and `headers`, which is where the token goes:

```yaml
telemetry:
  forward_to:
    - url: https://otel.internal.example.com:4318
      headers:
        Authorization: Bearer ${OTEL_TOKEN}
```

`${OTEL_TOKEN}` is read from the environment at boot, and boot fails if it is undefined. The gateway doesn't buffer, retry or store telemetry, so an export that doesn't reach a destination is dropped. It logs a warning when a destination fails, and the exporting client receives a success response either way.